Every time the analytics feature of a cycling-club app runs a route-processing job, the developer's script describes the workspace setup again from the top. Two jobs have already drifted apart because one copy of that setup was edited and the other was forgotten.

Claude Managed Agents separates out this concern as the Environment, served at `/v1/environments`. An Environment is a template: it defines the configuration for provisioning containers, the isolated compute instances in which an agent's tools execute. The template is not the running machine. It describes how a container is provisioned, and the container is what results. It is also distinct from the Agent, which holds the model, system prompt and tools. When the developer starts a session at `/v1/sessions`, that session references an environment together with the agent's ID and the initial instructions.